A travel agency runs its itinerary builder on Claude Opus 5 and is piloting Claude Opus 5.5. Agents occasionally leave to phone a hotel, and the developer wants one rule for keeping the long trip context cheap to reuse.

Prompt caching on the Claude API offers two routes: the 1-hour cache duration, or keep-alive requests, sent with `max_tokens: 1`, that refresh the 5-minute cache. The winner depends on the model. With 5% and 10% of turns paused in Anthropic's measurements, keep-alive requests cost 8% to 18% less than the 1-hour setting on Claude Opus 5.5, or about 10% to 15% less once between-session noise is removed. On Claude Opus 5 no difference was measurable.

Production should use the 1-hour duration, the setting to use on Claude Opus 5 and Claude Sonnet 5. The pilot can try keep-alive requests, provided pauses stay occasional; pausing before every turn made them costlier.